Scrolling through old eval logs for a greenhouse irrigation advisor on Claude Sonnet 5.5, an engineer notices that several long conversations ended in HTTP 400 responses soon after the app truncated their history. The team had intended to cite that run's score as the "before" figure.

The cause of those errors needs to be established first. Under preserved thinking, the Claude API recomputes the conversation recorded in each `thinking` block's `signature`; after an edit such as truncation, it either drops the later reasoning (`drop_block`) or fails the request (`error`). The three-arm validation protocol reuses the eval's existing score as Arm 1, the baseline, but that score is clean only if its runs got no 400s from this check. If these 400s came from it, the score is not a clean reference for judging whether the fixed harness lands within noise of the original.